Priya runs platform engineering at a logistics company. Her organization sends tracing data from several workspaces to one monitoring backend, and a retired prototype workspace is still named in that backend's setup. She wants to take out that single entry and leave the rest alone.

The Claude API has a beta endpoint for this, called Remove a Telemetry Destination Workspace. A telemetry destination is the place that receives spans from workspaces, and it can carry a list of workspaces. Each call removes exactly one workspace from that list:

```
DELETE /v1/organizations/telemetry_destinations/{destination_id}/workspaces/{workspace_id}
```

Priya puts the destination's ID and the prototype's workspace ID in the path. Before sending it, she checks what kind of list the destination uses, because removal stops the workspace's spans under `include` but starts them under `exclude`.